A florist's delivery-planning agent reads orders from an outside service that uses OAuth sign-in. It works right after setup, then loses access to that service later on, even though nobody changed the agent.

On a self-hosted Claude Managed Agents server, check the allowlist. The agent's tools come from a Model Context Protocol (MCP) server, and its OAuth tokens sit in an `mcp_oauth` vault credential. To refresh the access token, the self-hosted server has to reach the OAuth token endpoint, so that endpoint's exact hostname must be listed in `mcp.allowed_hostnames`. Without that entry the refresh can't happen, and the agent loses access once the token expires.

Supposing the florist's token endpoint is at `auth.example.com`, the settings file lists both hosts:

```yaml
mcp:
  allowed_hostnames:
    - mcp.example.com
    - auth.example.com
```

Apply the change after editing the file.